Tool handlers in the example Rust Model Context Protocol (MCP) weather server, `get_alerts` and `get_forecast`, live as methods in a single impl block, and three pieces of `rmcp` code surround them. The block carries the attribute `#[tool_router(router = tool_router)]`. The constructor sets `tool_router: Self::tool_router()`. The field it sets has the type `ToolRouter<Weather>` and belongs to the `Clone`-deriving struct named `Weather`.

```rust
#[tool_router(router = tool_router)]
impl Weather {
    fn new() -> Self {
        Self {
            tool_router: Self::tool_router(),
        }
    }
    // tool methods follow here
}

#[derive(Clone)]
pub struct Weather {
    tool_router: ToolRouter<Weather>,
}
```